`line_item_cardinality` is the Xero field that gives the number of lines on a document, and a value above 1 marks a split. A split bill is still one document, however many line items it has. The month-end-prep skill in Anthropic's Small Business plugin therefore translates its QuickBooks rule, "group by `TxnID` before comparing," into "compare documents, never lines" for Xero. Two lines on the same bill are never treated as a duplicate pair.